Lint in the Anthropic C# SDK repository (anthropics/anthropic-sdk-csharp) combines csharpier, at a pinned version obtained through `dotnet tool restore`, with `dotnet format style` and `dotnet format analyzers` at info severity. The csharpier part is:

```bash
dotnet tool restore
dotnet csharpier check .
```

Because the severity is info, even IDE and CA suggestions make lint fail. CI, not a local run, decides the result. CLAUDE.md prefers fixing a finding to suppressing it and asks for a comment on any suppression that is genuinely needed.